"Propagate" and "convey" are defined terms in the GNU General Public License version 3. To propagate a work is to do anything with it that, without permission, would make one directly or secondarily liable for infringement under applicable copyright law, except executing it on a computer or modifying a private copy. To convey a work is any kind of propagation that enables other parties to make or receive copies. Mere interaction with a user through a computer network, with no transfer of a copy, is not conveying.